**With async tools, when should I answer subagent tool calls?**

*My Claude Managed Agents client collects pending tool calls and answers them once it sees an idle event. I'm now using async tools in a multiagent session. Keep that design?*

Change it. With async tools in a Managed Agents (beta) multiagent session, answer each call at its own event, and don't use an idle event as the trigger. Subagent requests that need your client are cross-posted to the primary thread, so they arrive on the session stream you already read. Handle each call there: an approval goes out as `user.tool_confirmation` with `tool_use_id`, and a custom tool's output as `user.custom_tool_result` with `custom_tool_use_id`. The server uses that ID to route the reply to the thread that made the call.